# Design note: Claude Desktop versions for gateway spend limit features

This note sets an update target for an organization whose Claude Desktop traffic passes through an LLM gateway with spend limits. Each behavior has its own minimum version.

| Version | What it adds |
|---|---|
| 4.23118.0 | When a Claude apps gateway blocks a user with `429`, local Code sessions outside WSL show **Spend limit reached** with the gateway's message. |
| 19.9903.0 | Other Code sessions show that card too, with `Ask your admin for a higher limit.` replacing the gateway's message. |
| 19.56994.0 | Limits display for single sign-on with an identity provider or a credential helper. With gateway-run sign-in, the near-limit notice appears; earlier versions show limits under **Settings > Usage**. |
| 20.10192.0 | The **Apps gateway admin** page counts users currently blocked by a spend limit and lists them on a click, if the gateway's version supports it. |
| 20.12914.0 | Claude apps gateway users can click **Request more** when their group's shared budget is used up, if the gateway's version supports it. |
| 20.24353.0 | A `429` or `400` error of `type` `budget_exceeded` whose message says "budget exceeded" yields **Spend limit reached** in Code and **Stopped by a limit** in the Claude tab. |

**Decision:** target 20.24353.0 or later, which covers every row.

**Include admins.** An admin on a version before 20.12914.0 sees a group budget request as a request for the user's own limit, and raising that limit doesn't help.

**Not solved by updating.** With a static API key or the `x-api-key` auth scheme, Claude Desktop doesn't request limits.